Every plugin version in the Claude Enterprise Plugins API freezes the files from one upload, and that snapshot is immutable. Six fields describe it: `display_name`, `description`, `manifest_version`, `content_scan`, `components` and `reach`. The plugin object exposes fields with those same names, but there they describe the served version, the one members currently receive. On a version object, the values belong to that specific version, whether it is served or not.